**$2/$10 per Mtok shown as a standard list price**

A price of $2/$10 per million tokens (Mtok) stopped being labeled a limited-time promotion in Claude Code on August 25, 2026, and was displayed as the regular list price from then on. The model in question was Sonnet 5. Release 2.1.243 made the edit in two places, the `claude-api` skill bundled with Claude Code and the picker opened by `/model`.